In an MDM (mobile device management) profile, Claude Desktop's `disableDeploymentModeChooser` key keeps that profile in charge of the device. A value sent only by the bootstrap server, which returns configuration to the app, does not do this. Without the key, a user can sign in to Claude.ai with an organization that configures Claude Desktop in the Admin Console. The device then mostly follows that organization's configuration, at later launches too. Setting `forceLoginOrgUUID` in the profile limits the move to the organizations that it lists.